**Client assertion in Linked billing**

A client assertion is a JWT, issued by the developer's identity provider for the OAuth app's **Expected audience**. In Linked billing, the beta Claude API feature that bills requests to a customer's Claude organization, requests to `auth.claude.com` need one. Anthropic's sample code takes it in one of two ways: from the file named by `CLIENT_ASSERTION_FILE`, or substituted for the placeholder `YOUR_CLIENT_ASSERTION_JWT`. In a shell, with an example path:

```bash
export CLIENT_ASSERTION_FILE=/path/to/client-assertion.jwt
```